**Q: I asked my Claude Opus 5.6 coding agent for progress updates. Short ones show up fine, but I also see empty `thinking` blocks in the Claude API response. I thought all updates came back as plain text?**

Only some do. Claude Opus 5.6 delivers its plan and most short updates as `text` blocks. Updates longer than a sentence or two arrive as progress-update `thinking` blocks, and those are empty by default. An interface that renders only `text` blocks therefore misses the longer updates.

To get content in those blocks, send `thinking: {"type": "adaptive", "display": "updates"}` with the `thinking-display-updates-2026-08-18` beta. Each progress-update block then holds a summary of its update, which you can show to users.